Answers about the Quran can rest on the Arabic text itself, on translations, and on tafsir (commentary on the Quran's meaning). One Claude marketplace plugin says in its listing that it bases responses on all three, describing the Arabic text as verified and the tafsir as authentic, and taking them straight from what it calls the canonical sources of quran.com and quran.org. That plugin is Quran.ai.